Caption voice drift is a failure mode described in the gotchas file of the canva-creator skill, part of Anthropic's Small Business plugin. It tends to occur when 12–20 captions are drafted in one pass: the early captions follow the voice markers in the brief, while later ones slip into generic marketing copy. The file says that owners notice immediately. In its example, Post 1 reads "Our handmade candles are the perfect summer gift 🌿", matching a brief that asks for "warm, conversational", while Post 10 has become "Elevate your ambiance with our artisanal fragrance collection."